**Agent is `active` again, workflow run hasn't moved. Bug? Self-hosted Claude Managed Agents.**

That's the expected behavior. A workflow run that paused together with its agent remains paused after the agent is unpaused. To get it going, send the run's session a message asking the agent to resume that run.

Don't leave it waiting too long if you want it to finish. Time spent paused counts toward the run's time limit, so a run has less time left after a pause than it had going in. A run that reaches its limit ends, and that ending can make the agent start a turn without a message.